**Scenario: Rewriting a System Prompt with the Anthropic Terraform Provider**

Marta maintains a Claude Managed Agents agent through the Anthropic Terraform provider (beta). An agent bundles a model, a system prompt and tools. The part of her resource that matters today looks like this, with the `tools` list omitted:

```hcl
resource "anthropic_beta_agent" "assistant" {
  name = "quickstart-assistant"

  model = {
    id = "claude-opus-5-6"
  }

  system = "You are a concise, careful assistant."
}
```

She leaves the `model` object and its `id` alone and rewrites only the `system` string.

Before planning, she inspects her shell. She signed in earlier with `ant auth login`, but her shell also exports `ANTHROPIC_AUTH_TOKEN`. In the provider's lookup order, that variable wins over a saved login, and so does `ANTHROPIC_API_KEY`. Since she wants the provider to use her login, she runs `unset ANTHROPIC_AUTH_TOKEN`.

Her colleague Dev asks what the apply will do to the agent. Marta explains that agents are versioned on the server, and that every change to an `anthropic_beta_agent` publishes a new version. A one-line prompt edit counts as a change. The resource exports a `version` attribute for anyone who needs to pin to a particular one.

Dev then asks where to find the IDs for starting a session. The configuration follows the provider's quickstart, which exposes them as two outputs. `agent_id` has the value `anthropic_beta_agent.assistant.id`, and `environment_id` has the value `anthropic_beta_environment.sandbox.id`, the ID of the cloud container definition where the agent's tools run.